On Monday, a mobile developer named Tomás worked out a naming rule with one AI assistant. On Tuesday his colleague Hana is working in Claude Code and needs that same rule, but she was not in his conversation. She asks whether something written down through one assistant can be read back through a different one.

With KoalaFix, a shared-memory connector in the Claude marketplace, it can. Claude, Claude Code and the other AI assistants a team uses all connect to the same hosted server over MCP. Because they reach one server, a note saved from one assistant can be recalled from another. If Tomás records the rule for the team from his assistant using KoalaFix's `remember` tool, Hana can ask for it from Claude Code using the `recall` tool.